**Replacing a pasted function list in a library app**

A developer building a library catalog assistant pastes a paragraph into the prompt that explains her search function. She then scans Claude's prose for something resembling a call, and the format keeps drifting.

The Claude API has a dedicated place for this: client tools go in the top-level `tools` parameter of the request. A user-defined tool has a `name`, a `description` and an `input_schema`. The description is detailed plain text covering what the tool does, when to use it and how it behaves. The schema is a JSON Schema object that defines the expected parameters. An optional fourth field, `input_examples`, holds sample inputs.

```json
{
  "name": "search_catalog",
  "description": "Searches the library catalog by title. Use it when a patron asks whether a book is held. It returns matching titles and availability. It does not place holds.",
  "input_schema": {
    "type": "object",
    "properties": {
      "title": {"type": "string", "description": "Full or partial book title"}
    },
    "required": ["title"]
  }
}
```